Base prices double twice across the upper part of the current Claude lineup. The step from $2 / $10 to $4 / $20 per million input / output tokens moves from Claude Sonnet 5.6 to Claude Opus 5.6, and the step to $8 / $40 arrives at Claude Fable 5.2. Comparative latency, which is relative to the lineup, goes from Fast for Sonnet 5.6 to Moderate for both of the pricier models. Below all three, starting from $0.10 / $0.50 and rated Fastest, is Claude Haiku 5.5.